A patent-search service plans to encrypt with a key it controls. On the morning that its access to Anthropic's safeguards program arrives, the security lead can't find anywhere to register the key and considers creating the workspace first.

He should wait on both. With Enterprise Frontier Safeguards (EFS) on Claude Platform, customer-managed keys are optional, and access to them can arrive a day later than access to EFS. To check, he opens the Claude Console's Data retention page (platform.claude.com/data-controls/retention), selects **Organization**, and looks for **Encryption keys**. Until it shows there, he neither registers the key nor creates the workspace. The rule is the same whether the key belongs to the platform or to one of its customers.

Should **Encryption keys** still be absent after a day, he asks the account team or contacts support.